In the Usage and Cost Analytics API (beta), Workload Identity Federation can take the place of an Admin API key for Claude Console organizations. The API reports an organization's historical token usage and cost. The organization uses a federation rule that carries the `org:admin` scope, and the service that collects the data then receives short-lived tokens. Since the service holds no long-lived key, there is no such key to leak.